# How to choose an advisor model in Claude Code

The advisor is a server-side tool that Claude can call during a Claude Code session, and the `advisorModel` setting decides which model answers that call. The setting is unset by default, which leaves the advisor off. The advisor is deprecated and turns off starting in January 2027.

**1. Accept the consent first if you want Fable.** Some accounts require the usage-credits consent. On such an account, run `/model fable` and accept it before going further. If you skip this step, picking Fable as the advisor saves nothing, and Claude Code tells you to run `/model fable` first.

**2. Run `/advisor`.** The picker shows your current choice, the models that can advise, and **No advisor**. Claude Code writes your pick to `advisorModel` in `~/.claude/settings.json`, so hand editing is rarely needed.

**3. Check where you made the pick.** A choice made from a Remote Control client, or in a session attached to a remote worker, lasts for that session only and leaves the key unchanged.

**4. Edit a file if you prefer.** The key is accepted in user, project, local and managed settings. Its value is a string:

```json
{
  "advisorModel": "opus"
}
```

The aliases `"fable"`, `"opus"` and `"sonnet"` each resolve to Claude Code's current default version of that model family. To name one version, write a full model ID such as `"claude-opus-5-5"`. Two limits apply to the value: the advisor must be at least as capable as your main model, and `"fable"` requires Fable access.

To turn the advisor off again, unset the key.